A neurologist interested in patient-facing chatbots wants to know what a nonprofit that runs one would argue before a professional audience. David-Alexandre Jost, Chief Technology and Innovations Officer of the Epilepsy Foundation, told Anthropic that the Foundation had just submitted an abstract to the American Epilepsy Society. If it was accepted, the Foundation would be on a panel in December making two points: that empathy is required in a conversational chatbot like Sage, its Claude-powered epilepsy assistant, and that it is important to ground such a chatbot in content you own, with a team behind it that can do the editorial process. Jost also hoped to join a panel at another conference on the technical side, covering how to audit, with observability, the iterative process of getting a better chatbot out.